An operations analyst has been asked to summarize, for a vendor review, what a Claude add-on for her firm's commercial leasing system exposes. She needs a count and a quick way to group the items. The add-on is the Yardi Deal Manager plugin, which connects Yardi Deal Manager data to Claude, and its Claude marketplace listing shows 14 tools. Every tool name starts with the prefix `dm_`, followed by a word for its area, so the names sort into six groups:

- `dm_deals_`, for deals: six tools
- `dm_reports_`, for reports: three tools
- `dm_proposals_`, for proposals: two tools
- `dm_object_`, for object details: one tool
- `dm_pendingtask_`, for pending tasks: one tool
- `dm_tenant_`, for tenants: one tool

The groups add up to 14, with deals the largest, and she can use them as the headings of her summary.